**Q: I'm embedding the Claude Agent SDK for TypeScript in our desktop product. Can my app hand policy-level settings to Claude Code directly, or would that override whatever a customer's IT team has set?**

You can pass them directly, and they won't override IT. Version 0.2.118 of the Claude Agent SDK for TypeScript added `Options.managedSettings` for embedders, meaning applications that run the SDK inside their own product. It passes policy-tier settings in memory to the Claude Code CLI process that the SDK spawns. These settings are honored below IT-controlled managed sources, so an IT-managed source ranks above anything your app supplies through `Options.managedSettings`. Treat the option as your application's own policy layer, with the IT-controlled one still on top.